**PDF links with spaces, and no temp files**

*The leases I want Claude to summarize live at URLs with spaces in the file names. I'd also like to avoid writing them to disk. Python. Doable?*

Yes. Anthropic's legal summarization example handles both while preparing the data, which means extracting the PDF's text and cleaning it before summarizing:

```python
from io import BytesIO
import re

import pypdf
import requests


def get_llm_text(pdf_file):
    reader = pypdf.PdfReader(pdf_file)
    text = "\n".join([page.extract_text() for page in reader.pages])
    text = re.sub(r"\n\s*\d+\s*\n", "\n", text)  # page numbers
    text = re.sub(r"\s+", " ", text)  # extra whitespace
    return text


url = url.replace(" ", "%20")
response = requests.get(url)
document_text = get_llm_text(BytesIO(response.content))
```

With `url` set to your link, spaces become `%20`, and `BytesIO(response.content)` keeps the file in memory. `pypdf.PdfReader` reads it, and two regular expressions strip page numbers and extra whitespace.